**Can't we run the same migration steps on all our Claude Enterprise MCP tunnels and be done with it?**

No. The path to the current release depends on what each tunnel is running today, and steps meant for a different starting point can cut that tunnel off.

A tunnel needs migrating in two cases: the release it runs isn't one of the supported releases, or you need a later release than the one it has. To find its starting point, open Organization settings > Tunnels at claude.ai/admin-settings/tunnels and go to that tunnel's page. What appears there, such as a Connect tokens section, a banner or a Beta token, determines which procedure applies. Check every tunnel individually before changing anything.